A solo developer maintaining a budgeting app assumes that, once a slow test run is underway, she can send only the outcome and the server will remember which job it belongs to.

With async tools on the Claude Messages API, a call's state is read only from the conversation. Every request resends the same `tools`, including `{ "type": "wait_20261101", "name": "wait" }`, and the full `messages` history. For a `run_tests` tool on `claude-opus-5-6`, the third request holds five messages:

1. The user's task.
2. Claude's `run_tests` call.
3. The running result, a `tool_result` with `status: "running"`.
4. Claude's text plus its `wait` call.
5. A `user` message with the wait result and the test outcome.

The second request has the same `tools` and only the first three messages. Her application runs the job, tracks open calls and does the waiting, since the API doesn't report which calls are running. Claude Opus 4.8 and newer models support the feature.